**Most of our input comes from prompt cache hits. If we leave Claude Opus 4.7, do cached reads just scale with the new input price?**

Not by the same ratio, because the cache-read percentage depends on the model:

- **10%** of base input price: Claude Opus 4.7
- **5%**: Claude Opus 5.6, Claude Opus 5.5, Claude Sonnet 5.6, Claude Sonnet 5.5
- **2.5%**: Claude Fable 5.2, Claude Mythos 5.2, Claude Fable 5.1, Claude Mythos 5.1

Multiply the target model's own percentage by its own input price. Per million tokens, Claude Opus 4.7 reads cost $0.50 (10% of $5). Claude Opus 5.6 works out to $0.20 (5% of $4) and Claude Sonnet 5.6 to $0.10 (5% of $2). Claude Fable 5.2 also lands at $0.20 (2.5% of $8), despite its higher base input price.